Keeping one Model Context Protocol (MCP) specification for JSON-RPC and a second one for gRPC would cost considerable upkeep, and the parallel documents could become inconsistent. Defining payloads apart from the RPC methods that carry them was judged the superior design for those two reasons. The choice is recorded in the rationale of SEP-1319, the proposal created on 2025-08-08 that went on to Final status.